Lucia, a freelance developer, has customized the status line in Claude Code, Anthropic's terminal coding tool. She wants it to show what percentage of the context window her conversation has used, and she wants that number to be accurate.

Two releases supplied the data. Claude Code 2.0.65 added context window information to the status line input, meaning the data that Claude Code passes to the status line. Version 2.0.70 then added a field to that input:

```
current_usage
```

The `current_usage` field is what enables accurate context window percentage calculations. The order matters for Lucia: on 2.0.65 she would have context window information but not this field, since it first appeared in 2.0.70. To build her percentage on `current_usage`, she needs a version that includes that addition.